**Two kinds of workspace membership in the Claude API**

The Workspaces endpoints of the Claude API keep two parallel sets of membership operations. One set manages workspace members, each identified by a `user_id`. The other manages service account workspace members, each identified by a `service_account_id`. Both sets sit beneath `/v1/organizations/workspaces/{workspace_id}` and follow the same arrangement of methods.

Each set begins with a collection path. For workspace members it is `/v1/organizations/workspaces/{workspace_id}/members`, where `GET` performs List Workspace Members and `POST` performs Create Workspace Member. For service accounts it is `/v1/organizations/workspaces/{workspace_id}/service_accounts`, where `GET` performs List Service Account Workspace Members and `POST` performs Create Service Account Workspace Member.

Adding an identifier to the collection path selects one member. At `/v1/organizations/workspaces/{workspace_id}/members/{user_id}`, a `GET` request retrieves that member, a `POST` request updates the member, and a `DELETE` request deletes the member. The path `/v1/organizations/workspaces/{workspace_id}/service_accounts/{service_account_id}` accepts the same three methods for a single service account member. In both sets, updates are made with `POST`.

The service account endpoints carry an explicit authentication condition. Listing or creating service account members requires an OAuth access token with the `org:admin` scope, and so does getting, updating or deleting one. Admin API keys are not accepted for any of these service account calls.